Message threads makes each Messages API request smaller, but it does not lower token usage. Anthropic explains that Claude still reads the full conversation on every turn, even though the client transmits only the new messages and the ID of the previous response. Token usage therefore stays the same as it would be without the feature.